**How many hook scripts can I give the self-hosted Agent Proxy? I was planning one per host.**

Just one. The self-hosted Agent Proxy supports a single, optional request hook: an executable file named `request`, placed in the folder that the `SELF_HOSTED_AGENT_PROXY_HOOKS_DIR` environment variable names. The file can be a program, or a script whose interpreter is present on the proxy's machine.

Every rule you want goes into that one hook, and you select which rules apply by looking at the request's host. That gives you per-host behavior without per-host files. The hook runs before Anthropic checks the request, and it can either block the request or answer it itself.